The web search and web fetch tools in self-hosted Claude Managed Agents are run by the inference provider, the service that answers the server's model calls, wherever that provider offers them. The server opens no connection of its own on their behalf. Both tools start out disabled and stay that way until you turn on the web tools in the server's settings.